# Worked example: translating four Claude Desktop MDM keys into JSON

Claude Desktop's managed configuration has two spellings for each setting. The MDM key name is used for plist or registry deployment, and a nested JSON shape is used for a local file or for bootstrap remote configuration. The names often differ, so an administrator moving a profile from one form to the other has to translate each key.

Suppose an MDM profile sets these four keys:

| MDM key | Type | Added in | Purpose |
| - | - | - | - |
| `otlpAttrMaxChars` | integer | v2.31226.0 (2026-10-08) | Telemetry attribute length limit |
| `desktopHome` | enum | v2.31226.0 (2026-10-08) | Desktop home |
| `microsoftAuthDefaultAccount` | enum | v2.26454.0 (2026-10-06) | Microsoft 365 sign-in with the Windows account |
| `deniedPluginMcpServers` | object[] | v2.16120.0 (2026-09-29) | Blocked plugin MCP servers |

The equivalent JSON, with placeholders where the values go, looks like this:

```json
{
  "otlp": {
    "attrMaxChars": "<integer>"
  },
  "chatSurface": {
    "desktopHome": "<standard|off>"
  },
  "authentication": {
    "microsoftAuthDefaultAccount": "<enabled|disabled>"
  },
  "mcp": {
    "deniedPluginServers": [
      {
        "serverUrl": "<string>"
      }
    ]
  }
}
```

Two keys keep their names and only gain a parent object. `desktopHome` sits under `chatSurface` and takes `standard` or `off`, while `microsoftAuthDefaultAccount` sits under `authentication` and takes `enabled` or `disabled`.

The other two are renamed. The `otlp` prefix of `otlpAttrMaxChars` becomes the parent, leaving `attrMaxChars` as the field, and its placeholder is replaced with an integer. For the block list, the `Mcp` part of `deniedPluginMcpServers` moves out to the parent `mcp`, and the field is called `deniedPluginServers`. Its entries are objects with a `serverUrl` string, not bare strings.